In a local newsroom's headline tool, the stylebook and the beat guide serve editors all shift, while the current wire summary is replaced within minutes. The developer wants the first two kept longer than the third, and the draft request happens to list the summary first.

Prompt caching allows both lifetimes in one Claude API request, with one constraint: longer TTLs (time to live) must appear before shorter ones. A 1-hour cache entry has to come before any 5-minute entries, so the summary moves to the end. Several 1-hour `cache_control` breakpoints can precede a final 5-minute one:

```json
"system": [
  {"type": "text", "text": "Stylebook...",
   "cache_control": {"type": "ephemeral", "ttl": "1h"}},
  {"type": "text", "text": "Beat guide...",
   "cache_control": {"type": "ephemeral", "ttl": "1h"}},
  {"type": "text", "text": "Wire summary...",
   "cache_control": {"type": "ephemeral"}}
]
```